**Q: Custom classifier for org-wide Claude Approvals rules: where does it live, and what do I call it in YAML?**

Save it in `claude-config`, the config repository that holds your organization policy, in the `.claude/classifiers/<name>/` folder. The name you write depends on which policy file refers to it. The organization policy, which is the `.claude/approvals.yml` inside `claude-config`, can reference the classifier as `repo/<name>`. Policy files in your other repositories reference the same classifier as `org/<name>`, once it's merged into the config repository.

Two cautions apply. An organization rule that uses a custom classifier can be billed for runs in every repository it matches, even in observe mode. Before you delete a shared classifier, remove the references to it, or Approvals refuses those policy files.